**On the Claude API I think of Skills as workspace-scoped. Same access boundary on Claude Models on Google Cloud (Anthropic managed)?**

Ownership looks similar, but the access boundary is different. On Claude Models on Google Cloud (Anthropic managed), each Agent Skill belongs to one workspace. Permissions, however, come from IAM roles, and an IAM role applies to every workspace in the Google Cloud project. Workspaces consequently don't separate who can read, use or manage Skills.

Suppose an analytics group and a marketing group each get a workspace inside one project. A role granted in that project reaches the Skills in both workspaces. When the two groups need separate access, give each one its own Google Cloud project instead of another workspace.